**Q: We mostly do landlord-tenant work in Chicago. What does the legal-clinic plugin already have for housing deadlines?**

It has four housing rows, all unconfirmed hints inside `[FILL IN]` placeholders that the supervisor must verify. The Illinois plausibility-bands file in Anthropic's Claude for Law School Clinics plugin, which lists typical deadline ranges, suggests a 5-day notice for nonpayment of rent under 735 ILCS 5/9-209 and labels it a cure period to confirm against the statute. For breach of lease it suggests a 10-day notice under 735 ILCS 5/9-210. The eviction response is described as "short, often days not weeks", citing 735 ILCS 5/9-106.1 and local rule. Security-deposit return is hinted at 45 days after termination under Chicago RLTO § 5-12-080, which the file marks as city-specific.